A developer who wants to be walked through setting up Claude Managed Agents, Anthropic's hosted harness for long-running, asynchronous, stateful agent work, can get that guidance without leaving Claude Code. The `cma-primitives.md` inventory in the anthropics/launch-your-agent repository lists an in-Claude-Code helper for this purpose, and it is invoked with the command `/claude-api managed-agents-onboard`.